**How does the clinical-trial-protocol skill get Claude up to speed on the earlier parts of a protocol before it drafts the later ones?**

Before writing Sections 8-11, the clinical-trial-protocol skill in Anthropic's anthropics/healthcare repository has Claude read the protocol template, focusing on Sections 8-11. Claude also reads two waypoint files, the saved outputs of earlier steps: `waypoints/02_protocol_foundation.md` and `waypoints/03_protocol_intervention.md`. These supply the existing context, especially the study design, endpoints, population and Schedule of Activities. The skill then lists what Claude should internalize: the template structure for Sections 8-11, content depth targets from shared guidance, the sample size calculation results, and the quality principles "comprehensive over brief, specific over generic."